**Q: Staging is moving into its own Entra tenant. Since it's all login.microsoftonline.com, the Anthropic issuer we made for production covers it too, right?**

It doesn't. The issuer URL contains the tenant ID, so every Microsoft Entra tenant you federate with the Claude API needs its own federation issuer record. A record for staging with v2.0 managed identity tokens looks like this:

```json
{
  "name": "azure-staging-tenant",
  "issuer_url": "https://login.microsoftonline.com/<TENANT_ID>/v2.0",
  "jwks": { "type": "discovery" },
  "max_jwt_lifetime_seconds": 86400
}
```

Use discovery mode for `jwks` on each record, since Entra publishes an OpenID Connect (OIDC) discovery document at the tenant-specific URL. Managed identities need the `86400` value, which keeps a leaked Entra token exchangeable for longer.